An MCP gateway, as Anthropic describes it in "Don't let infrastructure slow down your agent build" (December 14, 2026), puts one authenticated endpoint in front of all the MCP servers an agent uses to reach company systems. The agent receives one URL and a separate credential for each environment. The gateway checks identity, authorizes each tool, logs every call, and uses the credential to pick the route, either to a data snapshot or to production. Credentials belong in the company's secrets vault, where the runtime fetches them at start, and are never written into the agent's code or config.